**Q: I maintain the bootstrap server for our third-party Claude Desktop deployment. Did the response structure change in August 2026, and do I need to edit MDM profiles too?**

The nested v2 bootstrap response had a breaking change in Claude Desktop v1.25927.0 (2026-08-04), for third-party (3P) deployments. Four keys moved:

- `deploymentDisplayName` and `deploymentDisplaySubtitle` moved under `appearance`.
- `endUserAttribution` and `userContentRendererUrl` moved under `workspace`.

If your server sends any of these in the nested v2 format, update it to place them under the new parents. Your MDM (device management) profiles don't need a rename for this change, because the flat MDM key names were left unchanged.